The `/usage` command in Claude Code reports only on the session you are in. Comparing effort levels, the settings for how hard the model works, therefore means assembling the comparison yourself. Run the same prompt in separate sessions, one per level. At the end of each, check the usage, write down the session's token count, then exit and start the next run fresh:

```
/usage
/exit
```

Apart from the token total, the usage screen varies by plan.